The onboarding flow for a customer who applies to Anthropic for Enterprise Frontier Safeguards (EFS) sets two conditions for the platform. First, the applicant is served as a customer without EFS until the flow's last step, where the user profile ID is added to every request. Second, a platform with a non-promptable offering on Claude Platform checks which customers it can serve with EFS before it sends any links.